**Do parallel tool calls blow through the 20-block cache lookback?**

*My agent fires 30 tools in a single turn. That's 60 blocks with the results, so I assume the prompt cache is toast every time.*

That assumption is wrong on the Claude API. A prompt cache breakpoint (a `cache_control` marker) looks back at most 20 positions for an earlier entry, but positions aren't always individual blocks. A run of consecutive `tool_use` blocks counts as one position, and a run of consecutive `tool_result` blocks also counts as one.

Your 30 back-to-back calls therefore use one position, and the 30 back-to-back results use another. A turn full of parallel tool calls doesn't push the previous request's entry out of the window. Long sequential tool loops are a different case and can still exceed the limit.